`ZoomVideoSDKErrors_Internal_Error`, error code 2, is what the Zoom Video SDK on Linux returns when one of its methods is called from a `std::thread` or any other background thread. The rule behind it, stated in the Zoom plugin's troubleshooting guide, covers every API call without exception: all of them must be made from the GLib main thread.